# Decision guide: progress updates on AWS and Azure

Progress updates are the short status notes that Claude writes between tool calls. The Messages API shows them when `thinking.display` is `"updates"` and the request carries the `thinking-display-updates-2026-08-18` beta. Three AWS routes and the Azure-hosted Microsoft Foundry route all offer the beta, but their model lists differ. Start from the model that you need.

| Model | Amazon Bedrock (bedrock-runtime) | Amazon Bedrock | Claude Platform on AWS | Microsoft Foundry (hosted on Azure) |
| --- | --- | --- | --- | --- |
| Claude Fable 5.2 | Yes | No | Yes | No |
| Claude Mythos 5.2 | Yes | No | No | No |
| Claude Fable 5.1 | Yes | Yes | Yes | No |
| Claude Mythos 5.1 | Yes | Yes | No | No |
| Claude Fable 5 | Yes | Yes | Yes | No |
| Claude Opus 5.6 | Yes | No | Yes | No |
| Claude Opus 5.5 | Yes | Yes | Yes | Yes |
| Claude Sonnet 5.6 | Yes | No | Yes | Yes |
| Claude Sonnet 5.5 | Yes | Yes | Yes | Yes |

**If you need Claude Mythos 5.2 on AWS,** bedrock-runtime is the only route in this table that supports updates for it.

**If you need Claude Mythos 5.1,** either Bedrock route works. Claude Platform on AWS supports the feature on no Mythos model.

**If you run on Azure-hosted Foundry,** choose among Claude Opus 5.5, Claude Sonnet 5.6 and Claude Sonnet 5.5.

**If one model must work on all four,** pick Claude Opus 5.5 or Claude Sonnet 5.5.

Choosing bedrock-runtime also changes how you opt in. The beta name goes in the `anthropic_beta` array of the request body, as in this fragment:

```json
{
  "anthropic_beta": ["thinking-display-updates-2026-08-18"],
  "thinking": {"type": "adaptive", "display": "updates"}
}
```